**Q: Remote Control dropped in Claude Code. Now what?**

Read the reason first. When the link between an interactive Claude Code session on your machine and claude.ai/code or the Claude app fails, the `/rc` indicator changes to show the failure. Claude Code displays the reason in a notification and also adds it to the conversation.

In most cases, run `/remote-control` to reconnect. The exception is a reason saying the session changed somewhere else, for example that another connection took it over or that it was archived from another device. Reconnect then only if you want the session back.

If `/remote-control` opens a dialog reading `Remote Control isn't connected.`, do the step that the dialog names, such as running `/login`, or selecting **Continue** and trying again.